"It only answers questions about jammed printers," says the support lead at a company whose photo-printing app has a help chat running on the Claude API. She doubts that something so small counts as letting other people use Claude.

It counts. A support chatbot that an app's users talk to is a standard case for user profiles. The people typing into the chat are end customers, because they use Claude through the company's product, and their requests arrive under the company's organization. With no user profiles in place, a single user's activity in that chat can lead to a restriction or ban on the whole organization.

The developer creates a user profile for each end customer, sends the profile's ID on every chatbot request made for that customer, and confirms that the requests carry an ID.